`/variance-analysis`, a slash command in Anthropic's Finance & Accounting plugin, appears in the plugin's README with two kinds of comparison, a prior period and budget:

```
/variance-analysis revenue 2024-Q4 vs 2024-Q3
/variance-analysis opex 2024-12 vs budget
```

The first example analyzes revenue variances between two quarters, and the second investigates operating expense variances against budget. As the workflow's final step, the user reviews the waterfall analysis and provides context on unexplained variances.